`AnthropicServiceException` in the Claude C# SDK combines two cases: every error response, also caught by `AnthropicApiException`, and every error event in a stream, also caught by `AnthropicSseException`. `AnthropicIOException` handles a connection failure before a response arrives. `AnthropicException` spans all of these, with two gaps that .NET's own classes fill. A client timeout, where the SDK stopped waiting, is a `TaskCanceledException` from `System.Threading.Tasks`. A connection that drops in mid-stream is an `IOException` from `System.IO`.